Four of the five plugins in Rafael's folder appear when he starts Claude Code, and the fifth is missing with no error to explain why. He launched the session like this:

```bash
claude --plugin-dir ./plugins
```

The silence is expected behavior for a folder of plugins, which `--plugin-dir` supports in Claude Code v2.1.265 or later. Claude Code loads each immediate subfolder as a separate plugin when two conditions hold: the subfolder has a `.claude-plugin/plugin.json` manifest (the file that names the plugin), and its name has no leading `.`. Everything else in the folder is skipped without an error. When a plugin doesn't load, the things to check are its subfolder's name and its manifest. Rafael finds that his fifth folder is called `.drafts-plugin`, so he renames it `drafts-plugin`.